Volunteers at a regional food bank built donation-sorting agents, and a sponsor has offered its own proxy for all model traffic. Before the kickoff call, the lead developer wants a short list of what to ask the sponsor's engineers.

A self-hosted Claude Managed Agents server sends model calls through such a proxy when `inference.provider` is `gateway`. Three gateway settings are then required, and none has a default:

1. `inference.gateway.url`: the URL that receives model calls.
2. `inference.gateway.format`: the request format that the gateway accepts, which is `bedrock-invoke`, `anthropic-messages`, or `vertex-raw-predict`.
3. `inference.gateway.model_map`: each model ID that agents can name, mapped to the ID that the gateway expects. Every value is quoted, and the map is set in the settings file only.

So the questions are the address, the format, and the proxy's names for models. The credential source, `inference.credentials.supplier`, is required too. These settings apply only to the `gateway` provider.